# Troubleshooting: Claude Code on WSL ignores `/etc/claude-code`

**Symptom.** Managed settings placed in `/etc/claude-code/managed-settings.json` or `/etc/claude-code/managed-settings.d/` don't apply to Claude Code on WSL (Windows Subsystem for Linux).

**Background.** The managed key `wslInheritsWindowsSettings` decides whether WSL reads the Windows policy chain. It defaults to `false`, and then `/etc/claude-code` is the only location read. On native Windows the key does nothing.

**Cause 1: the chain is on and Windows supplies policy.** When the key is `true`, the Linux-side files are read only if no Windows admin document is present. This is intended behavior, so edit the Windows policy instead.

**Cause 2: the key has an invalid value (v2.1.282 or later).** Look for a startup warning that names the key. Claude Code accepts `true` and `false` with or without quotes, and it reads `null` as removing the key. Any other value in an admin-controlled Windows source counts as a present admin document with the chain turned on:

```json
{
  "wslInheritsWindowsSettings": "yes"
}
```

Here Claude Code skips `/etc/claude-code` and also HKCU, the per-user registry. Replace the value with `true`, `false` or `null`.

**Cause 3: Windows policy can't be read (v2.1.282 or later).** Claude Code skips `/etc/claude-code` when a managed settings file under `C:\Program Files\ClaudeCode\` exists but can't be read, or when the value in the machine-wide HKLM registry is too large to read. This skip applies with the chain on or off, so check for it even where the key is `false`. Setting the key to `false` doesn't avoid it.